Complaints at a fitness-tracking app point in opposite directions. Some members say harmless workout posts get hidden, and others report abuse that stayed up. The developer has been editing the Claude API moderation prompt by feel. A better production habit is to evaluate continuously: assess the system regularly with metrics such as precision and recall, then refine it step by step using that data.

Content moderation is a classification problem, so these standard measures apply. Precision is the share of flagged posts that truly break the rules, and a low value matches the first complaint. Recall is the share of rule-breaking posts that were caught, and a low value matches the second.

The results should drive changes to three things: the moderation prompts sent to Claude, the keywords and the assessment criteria. After each change, the developer measures again and repeats the cycle.